**The 200K assumed context window in Claude Desktop on 3P**

The 200K-token assumed window in Claude Desktop on third-party (3P) applies to a chat, task, or Code session on an `inferenceModels` entry without `supports1m` in two cases, on any provider. One is an ID for a model without a native 1M context window, such as `us.anthropic.claude-opus-4-6-v1`. The other is an unrecognized ID, such as a gateway routing alias, whose entry doesn't name the underlying Claude model with `behavesAs`. An administrator can set a larger context window if the deployment accepts 1M-token requests for the model.